**Organizations that can't get computer use**

The computer use beta for Claude Team and Enterprise, in which Claude takes screenshots and works in approved apps, isn't available to some organizations. Anthropic's November 20, 2026 changelog entry says these include organizations with the HIPAA-ready configuration, Zero Data Retention for Claude Code, customer-managed encryption keys, or FERPA or K-12 settings.